**The MDM delivery model for Claude Desktop**

MDM stands for mobile device management, the tooling an organization uses to push settings to its computers. Claude Desktop can receive its whole configuration this way. An administrator writes the configuration inside the app, exports it as a profile, and hands that profile to Jamf, Intune, Group Policy, or any other MDM for fleet-wide deployment. Because the profile holds the organization's full configuration, all devices that it targets end up with identical settings.

Authoring happens in the in-app configuration window, opened through **Developer → Configure Third-Party Inference…** once Developer Mode is enabled. A left sidebar divides the window into sections, and the administrator works through them in order. Each section corresponds to a group of configuration keys, the named settings that the profile carries. Values are validated during entry.

There is an alternative to putting everything in the profile. An organization can run a bootstrap server, a server that delivers configuration to the app. MDM still has a job in that design, but the profile shrinks to the bootstrap keys alone. The mechanics of exporting the profile and deploying it are the same in both models.

One behavior matters when predicting what users will see after deployment. In current versions of Claude Desktop, Unified Claude is on by default. It stays on by default even when the profile sets any of these keys to `false`:

- `chatTabEnabled`
- `chatAdvancedFileAnalysisEnabled`
- `coworkTabEnabled`

An administrator who deploys those three values should not assume that they switch Unified Claude off.